**`oauth-wag+jwt` and token verification in Claude Tag**

`oauth-wag+jwt` is one of two `typ` header values that an authorization server must accept on identity tokens from Claude Tag's federated agent access; the other is `JWT`. Some libraries reject `oauth-wag+jwt` until you configure them to allow it. The rest of the verification uses the issuer `https://identity.anthropic.com/agents`, signing keys taken from that issuer's discovery document, and ES256 as the only accepted algorithm.